A developer at a travel startup logs how long each piece of agent work took and how many tokens it consumed. Her code, which reads replies from Claude Managed Agents on Amazon Bedrock, throws a null error on a thread that was created but never started working.

Two fields on the session thread object in the beta Managed Agents API on Amazon Bedrock explain it. A thread is an execution thread within a session. Its `stats` field holds timing statistics, and its `usage` field holds cumulative token usage. Both stay null until the thread first runs. A populated `stats` object looks like this:

```json
"stats": {
  "active_seconds": 0,
  "duration_seconds": 0,
  "startup_seconds": 0
}
```

She adds a null check on `stats` and `usage` before reading them, including when she parses the Archive Session Thread response.